**`scripts/format` and gofmt in the Anthropic Terraform provider**

`scripts/format` is the script that applies code formatting in the anthropics/terraform-provider-anthropic repository. The Anthropic Terraform provider uses the standard gofmt code formatter as its code style, and this script is how contributors run it:

```sh
$ scripts/format
```

The pull request steps ask contributors to follow this code style when making their changes.